Being able to open Claude Code or Claude Cowork does not mean the session falls under Anthropic's Business Associate Agreement (BAA). If a Claude Enterprise organization has enabled HIPAA without applying the HIPAA configuration to those products, they stay usable wherever an Owner has turned them on, yet Cowork is uncovered and Claude Code is covered in only one case. That case is use in the terminal or Claude Desktop's Code tab with zero data retention (ZDR) for Claude Code, offered only to qualified accounts.